JSON Schema expresses "this value may be one type or another" with `anyOf`. A developer defining Claude's structured outputs in the Anthropic Ruby SDK gets that keyword from a type in an `Anthropic::BaseModel` class, without writing the schema by hand. The type is `Anthropic::UnionOf[T1, T2]`. Below, a field accepts either a float or a string.

```ruby
class Output < Anthropic::BaseModel
  required :value, Anthropic::UnionOf[Float, String]
end
```